Anthropic account teams can deliver the Enterprise Frontier Safeguards (EFS) eligibility list as a file to a company that offers EFS on Claude Platform on AWS or Claude Models on Google Cloud (Anthropic managed). The list is used when onboarding customers. Getting it from the team is the alternative to an API download, which has to come from a Claude Platform organization that is approved to offer EFS and has accepted the EFS terms.